Last week, Tomás's code review agent would stop and ask reviewers which approach they preferred. Then he locked it down so that it could only read and search files, and the questions disappeared.

The cause is the restriction itself. In the Claude Agent SDK, Claude asks clarifying questions by calling a tool named `AskUserQuestion`, which is available by default. Once a developer specifies a `tools` array to restrict Claude's capabilities, `AskUserQuestion` has to be listed in that array. Tomás listed only `Read`, `Glob` and `Grep`, so Claude had no way to ask. The fix in TypeScript is one more entry in the query options:

```typescript
tools: ["Read", "Glob", "Grep", "AskUserQuestion"],
```

The Python SDK takes the same list as `tools` in `ClaudeAgentOptions`. Tomás also keeps his `canUseTool` callback in the options, since that callback is where the questions are delivered.